An organization sign-in from Claude Code to an Enterprise Admin Console organization affects the whole computer. While it lasts, every Claude Code session there uses the organization's provider and settings, whatever the project, in the terminal and in VS Code alike. Four features aren't available during the sign-in: Remote Control, cloud sessions, voice mode, and connectors from the developer's claude.ai account.